`server_error` is the error value to use after a retry has also failed in sign-up from a connector, part of the beta for signing in with Claude. It covers your sign-in request to `auth.claude.com`, which asks who the person is, failing for some reason other than `access_denied`. On the first failure, keep the authorization request that Claude sent and offer the person another try. Should the failure persist, redirect to Claude's `redirect_uri` with Claude's `state` and `error=server_error`.